**Q: I'm new to this. How does Notion's task board actually hand work to Claude, and can it do more than one thing at a time?**

A: Notion built a task board on Claude Managed Agents, Anthropic's APIs for building and deploying agents, and the board acts as an orchestrator. A user creates a task and moves it to "ready to start," which invokes a Claude session. Claude then picks up context from connected pages, the design system, API docs and product requirements documents. Work isn't limited to a single task: Notion product manager Eric Liu said customers can kick off 30 or 40 jobs at the same time, and Notion's platform routes them to the right person for approvals.